**`file_text`, `insert_text`, `old_str` and `new_str`**

These four parameters carry text in the file-changing commands of Claude's text editor tool (`str_replace_based_edit_tool`, Claude Messages API), and each belongs to one command.

| Parameter | Command | Holds |
|---|---|---|
| `file_text` | `create` | content of the new file |
| `insert_text` | `insert` | text to add |
| `old_str` | `str_replace` | text to replace, matched exactly |
| `new_str` | `str_replace` | text that takes its place |

An application reads the key that matches the `command` value in the `tool_use` block's `input`.